**Q: Our shared Claude Code settings file points at my project, yet my teammates' spend shows as "Not in a project." What did I miss?**

Your teammates probably can't open the project. On Claude Enterprise, Claude Code and Cowork usage on someone's own computer only counts toward a project that person can open. If they can't, their usage shows as "Not in a project," or as "No tag" when the report is grouped by a tag.

When a shared settings file names a private project, you have two fixes. You can share the project with everyone who uses the file, though they can then see its contents. Alternatively, use a separate project just for tracking spend.